Claude Fable 5.1 launched with five token prices, each quoted in USD per million tokens. Input cost $10 and output cost $50. Prompt caching added three more rates: writing to the 5-minute cache was $12.50, writing to the 1-hour cache was $20, and reading from the cache was $0.25.